**Q: So with the `k12-lesson-plan-creation` skill, the visual in my math plan doesn't always get printed for students?**

Right, it depends on what the visual is. In this skill from Anthropic's k12-teacher-skills repository, the visual scaffold is registered as its own `shared` key in `lesson.json`, such as `shared.hundreds_chart` or `shared.tape_diagram`. It is a `data_table`, `number_line` or `fill_table` block, and it is pulled into the lesson plan next to the rationale. It goes onto the student page only when students work with it: a blank organizer, a number line to mark, or the data set the problems analyze. A worked reference table stays teacher-side, since printing it gives away the thinking.